# The Financial Ratio Calculator Skill in claude-cookbooks

Skills, as the Claude Skills Cookbook describes them, are organized packages of instructions, executable code and resources that give Claude specialized capabilities for specific tasks. One custom skill in Anthropic's claude-cookbooks GitHub repository is analyzing-financial-statements, defined at `skills/custom_skills/analyzing-financial-statements/SKILL.md`. The document carries the title "Financial Ratio Calculator Skill". Its purpose is investment analysis: it takes financial statement data and calculates key ratios and metrics for evaluating a company's performance, profitability, liquidity and valuation.

## The frontmatter

Two fields, a name and a description, sit in the frontmatter block at the very top of the file:

```yaml
---
name: analyzing-financial-statements
description: This skill calculates key financial ratios and metrics from financial statement data for investment analysis
---
```

## Six categories of measures

Below the frontmatter, the file groups what the skill calculates and interprets into six categories:

1. Profitability ratios
2. Liquidity ratios
3. Leverage ratios
4. Efficiency ratios
5. Valuation ratios
6. Per-share metrics

Five of these are families of ratios, and the sixth holds figures expressed per share.

## Stated limits

The file closes by naming four limitations. The skill depends on accurate financial data. The industry benchmarks it uses are general guidelines. Some of its ratios may not apply to all industries. Finally, historical data doesn't guarantee future performance, a caution that applies to results in any of the six categories calculated from past statements.